**Q: I was going to invite teachers to our Claude for Teachers organization by email. Is there a way to use our district login and keep staff from making personal accounts?**

Yes. Connect your identity provider, then turn on three settings: Require SSO (single sign-on), either just-in-time (JIT) or SCIM provisioning, and Restrict organization creation. JIT and SCIM are the two options for automatic account creation. Restrict organization creation is the setting that stops district email addresses from creating personal Claude accounts. This changes your invitation plan, because email invitations are disabled once automatic account creation is on in the Claude for Teachers organization.